A developer who reviews network access requests from an OpenShell sandbox wants to know how tight each one should be and what the agent does after filing it. NVIDIA's OpenShell Policy Advisor guide (v0.1.2) tells the agent to draft the narrowest rule: exact host, exact port, exact binary when known, exact method, and the smallest safe path.

The agent submits the proposal with `POST /v1/proposals` on `http://policy.local`, saves `accepted_chunk_ids` from the response (one ID per operation the gateway accepted), and tells the developer what it proposed. Then, for each accepted chunk ID, it waits for the decision:

```
GET /v1/proposals/{chunk_id}/wait?timeout=300
```

The value 300 is the longest timeout in seconds that the endpoint allows. The agent acts on the result that this call returns.